`TELEGRAM_ACCESS_MODE=static` is a setting for the Telegram plugin for Claude Code that pins the access config to whatever was on disk at boot. Ordinarily the server re-reads `~/.claude/channels/telegram/access.json` on every inbound message; static mode holds the boot-time config instead. Pairing, the flow in which an unknown sender receives a code that the owner approves, is unavailable in static mode because it requires runtime writes.

```
TELEGRAM_ACCESS_MODE=static
```